# Review of a dashboard plan for Claude for M365 telemetry

The plan under review reads log records from a custom OpenTelemetry collector delivered by an administrator-managed settings document, as Claude for Government provides for Claude for Excel, PowerPoint, Word, and Outlook. Four of its assumptions need correction.

**"Counting `office_agent.api_request` gives every model call."** That record covers completed calls only. Calls that are refused, fail, are cut off, or are stopped by the user arrive as `office_agent.api_error`. Auxiliary calls that the add-in makes for itself, such as context compaction (the `agent.compaction` span), the progress headline, and connection checks, produce no log record.

**"Tool output can be read from `office_agent.tool_result`."** The record is sent for each tool call recorded as an `agent.tool_execution` span, with traces on or off. Like `office_agent.user_prompt` and the two API records, it carries `event.name`, `duration_ms`, and its span's attributes, minus tool output and reply text.

**"Everything can be grouped by `user.email`."** A turn's spans and records name the member as `user.email` and `user.account_uuid`, and a Claude for Government sign-in adds `organization.id`. A model call that Claude makes while running a tool reports only the model and token counts.

**"Every prompt has an `office_agent.user_prompt` record."** The record is sent when the turn ends. If the task pane closes or reloads first, the add-in ends open spans with an error status and sends them, the prompt's span first, on a best-effort basis. Nothing is sent if the Office app gives no notice. `agent.subagent_stream` spans of model calls made by tools and `file.upload` spans of uploads in progress are not sent. Browsers allow 64 KB in total for closing requests, so anything that does not fit is lost, and a prompt alone can exceed that if the attribute size cap was raised.